**Q: I want users to see something happening while Claude Sonnet 5.6 works through a hard question. What should I display during the wait?**

Don't count on thinking summaries, the summarized form of the model's reasoning. On Claude Sonnet 5.6, each summary arrives only after the reasoning ends, even when you stream, so it can't serve as a live progress indicator. Show progress another way, or replace the summaries with thinking titles, which are in beta.

The same wait matters for your connection. If your requests go through LiteLLM, or through any client that waits for text, protect them against timing out while Claude Sonnet 5.6 is thinking.